An incomplete tool use block in a response from Claude, returned through Anthropic's API, can result from the response running into its token limit before the block was finished. In that case the request should be sent again with the limit raised. The value to raise is `max_tokens`. This fix appears in the evaluation log of the Claude Cookbook's retrieval augmented generation guide, dated July 2, 2024, and it applies when hitting that limit was the cause of the incomplete block.